**What exactly goes in `CLAUDE_CODE_PROCESS_WRAPPER`, and how do I quote a launcher argument that has a space in it? Single quotes, like in bash?**

Use double quotes. For most launchers the value is just the script's absolute path, like `/opt/corp/launcher`, and you can write the launcher's own arguments after it, as in `/opt/corp/launcher --profile cc`.

Claude Code parses the value as an argument list. Whitespace separates tokens, and double quotes group a token containing spaces. A single quote is an ordinary character, so `'a b'` becomes two tokens.

The `processWrapper` setting takes the same format. The variable requires Claude Code v2.1.208 or later and is ignored on Windows; the setting requires v2.1.210 or later.